**Meeting minutes: scoping a dashboard built on the Compliance API Activity Feed**

The team went through four requested panels and checked each against what `GET /v1/compliance/activities` returns.

**Panel 1: labels on uploaded files.** Approved. The feed shows Microsoft Purview sensitivity labels (MIP labels) for files that members upload to a chat or project.

**Panel 2: consent timeline.** Approved with a caption. The feed withholds any `user_consent_recorded` or `user_consent_revoked` activity that has no `organization_id`, old or new, so the caption will say that the panel covers only consent activities tied to an organization.

**Panel 3: step-up verification for the European office.** Blocked. Step-up events are account-level activities, meaning they belong to a member's account and are recorded only for email domains the parent organization has verified. The office uses `eu.example.com`, which the existing verification of `example.com` does not cover. An administrator would have to complete **Verify your domain(s)** in Set up single sign-on (SSO) for the subdomain.

The identity lead objected to doing this immediately. Because the parent organization requires SSO, the subdomain would take on that requirement for the same products once verified. Everyone with an `eu.example.com` address would have to use SSO, non-members included, and people who are not set up in the identity provider would be unable to sign in.

**Panel 4: a trend line for Panel 3 covering the weeks before verification.** Dropped. Recording for a domain starts on verification, and the feed does not backfill earlier activity.

**Actions.** The identity lead compares `eu.example.com` addresses with the identity provider's directory. Verification is scheduled after that comparison, and Panel 3 follows it.